In the Anthropic Python SDK, the client method `with_middleware()` attaches extra middleware to an individual call. Middleware is code that runs before the HTTP client sends a request and after it receives the response. The method leaves the original client as it was and hands back a copy. Inside that copy, the middleware that the client already had comes first and the newly added middleware comes last. The copy uses the same HTTP client as the original, so it must not be closed.

```python
# client is an existing Anthropic client; extra is a middleware function
message = client.with_middleware(extra).messages.create(
    model="claude-opus-5-6",
    max_tokens=1024,
    messages=[{"role": "user", "content": "Hello, Claude"}],
)
```